**Secret Manager secrets for Claude apps gateway on Google Cloud**

Secret Manager holds four secrets in the Google Cloud worked example of Claude apps gateway, a setup that is not a supported production deployment:

| Secret | Where its value comes from |
| - | - |
| `gateway-jwt-secret` | `openssl rand -base64 32` |
| `gateway-oidc-client-secret` | The OAuth client in Google Cloud Console |
| `gateway-postgres-url` | The Cloud SQL connection URL |
| `gateway-config` | The complete `gateway.yaml` |

Grant `roles/secretmanager.secretAccessor` to the `claude-gateway` service account so it can read them.